`previousMessageId` is the setter on the `DiagnosticsParam` builder that changes from turn to turn when cache diagnostics are used in the Claude API Java SDK. The first turn passes `(String) null`, and the cast is required because the call is ambiguous without it. Later turns pass the id of the previous message. Cache diagnostics are non-beta, and the cached block is marked with `CacheControlEphemeral`.

```java
// first turn
.diagnostics(DiagnosticsParam.builder().previousMessageId((String) null).build())

// later turns
.diagnostics(DiagnosticsParam.builder().previousMessageId(previous.id()).build())
```